The `stage_*` tools are how the merchant agent in anthropics/commerce-agents makes every write. There are five of them:

```
stage_listing_update
stage_price_update
stage_inventory_action
stage_promotion
stage_campaign
```

A call to any of them returns the staged record and a note, and emits a `change_update` event. None of them alters live state. The live system stays as it is until `apply_change` runs, and `apply_change` is the tool that performs the platform write.